**Why does some of Claude Sonnet 5.5's commentary between tool calls show up as thinking and some as text?**

*My agent logs are inconsistent. A quick remark arrives as a text block, but a longer explanation lands in a thinking block. Is that a bug?*

That split is normal for Claude Sonnet 5.5, and length decides it. While it works through tool calls on the Claude API, the model writes notes meant for the user, covering what it has just found and what it plans to do next. A note that runs past a sentence or two is returned as a progress-update `thinking` block. A shorter remark is returned as an ordinary `text` block. Code that tracks what the model has told the user therefore needs to look at both block types.